A marketing copywriter at an agency on the Claude for Work Team plan has a habit: whenever Claude drafts a weak tagline, he clicks the thumbs-down button, and when it nails one, he clicks thumbs-up. He assumed these clicks were just private ratings.

They are a way of reporting material to Anthropic. On commercial products such as Claude for Work (Team and Enterprise plans), Console and the Anthropic API, chats and coding sessions are not used for training by default. However, when a user explicitly reports materials, for example through the thumbs up/down feedback mechanisms, or otherwise explicitly opts in to training, Anthropic may use those materials to train its models. So if a draft contains an unreleased campaign he would rather not see used for training, he should skip the feedback buttons on that conversation.